**The `claude_code` system prompt preset with `append`**

The `claude_code` preset for `system_prompt` in the Python Claude Agent SDK keeps Claude Code's default system prompt, and its `append` key adds custom text to that prompt.

```python
ClaudeAgentOptions(
    system_prompt={"type": "preset", "preset": "claude_code", "append": ENGAGEMENT_CONTEXT},
)
```

In the Claude Cookbook vulnerability detection agent, the appended `ENGAGEMENT_CONTEXT` records the ground rules of the assessment: authorized by the code owner, run in an isolated read-only sandbox, with findings headed for responsible disclosure. Because the default prompt already states the working directory, the agent never has to guess its own location.